**Hook timeouts that let work carry on**

Not every slow hook callback stops an agent built with the Claude Agent SDK. If the tool result is retained and the turn goes on after Claude Code cancels a late callback, the event was `PostToolUse` or `PostToolUseFailure`. If the late callback is treated as contributing nothing while the session moves ahead using what the sibling hooks produced, the event was `SessionStart`, which TypeScript supports as a callback hook and Python offers only as a shell command hook in settings files.